Before an Android app can initialize a Zoom Contact Center chat, video or scheduled callback feature, it needs the matching service object. The Zoom plugin's Kotlin examples in anthropics/knowledge-work-plugins fetch that object with a separate call for each feature, and all three calls are made on `ZoomCCInterface`. Each pattern opens with one of these lines:

```kotlin
// chat
val service = ZoomCCInterface.getZoomCCChatService()
```

```kotlin
// video
val service = ZoomCCInterface.getZoomCCVideoService()
```

```kotlin
// scheduled callback
val service = ZoomCCInterface.getZoomCCScheduledCallbackService()
```